**Advisor resume loop broke after enabling Resumable Messages**

*For ages I've handled `pause_turn` by appending the assistant message and resending. I turned on Resumable Messages and now sometimes see 400s on the continuation.*

The continuation method changes once that feature is on. For a Claude Messages API request that uses the advisor tool (beta, letting an executor model consult an advisor model) and enables Resumable Messages (also beta), you continue a `pause_turn` response using its resumption token. A continuation that enables Resumable Messages but carries no token can be rejected with a 400 error, which matches your symptom.

One side effect matters for cost: when a turn is resumed by token, the advisor tool's `max_uses` cap counts per request instead of per turn, so the turn can exceed `max_uses` advisor calls.